**Suppose Claude isn't sure of the diagnosis, but the evidence points to a possible stored-energy hazard. I'd expect the breakdown-diagnosis skill in Claude for Manufacturing to raise the safety flag anyway. Does it?**

Your expectation matches the rule. The skill tells Claude never to leave the flag off because the diagnosis is uncertain, and says that "an uncertain stored-energy hazard is a safety implication."

The rule has a limit on the other side too: Claude must never set the flag on a feeling. The flag follows a list of triggers shown in the evidence, such as a defeated guard, stored energy or an electrical fault. When none is shown, the `safety_flagged` field is false and the `safety_reason` field says "none of the safety triggers shown".